The `--since` option limits a Claude Enterprise MCP tunnel's proxy log to the last 2 minutes, which is why you run the search within 2 minutes of a test tool call. On Helm, with your install name in place of `mcp-tunnel` if it differs:

```bash
kubectl -n mcp-tunnel logs -l app.kubernetes.io/component=gateway \
  -c mcp-proxy --prefix --tail=-1 --since=2m | grep "request completed"
```

On Docker Compose, from the deployment directory:

```bash
docker compose logs --since 2m mcp-proxy | grep "request completed"
```